A litigation manager receives three papers in one week: a grand jury subpoena, a regulator's demand, and a document request in someone else's lawsuit. He wonders whether Claude will treat them alike.

At hand-off, the subpoena-triage skill in Anthropic's claude-for-legal litigation-legal plugin routes them differently. For the grand jury subpoena, Claude is told to stop, flag it for escalation per the plugin's CLAUDE.md, and skip standard triage. For a civil investigative demand (CID), it flags that regulator-specific norms apply and recommends outside regulatory counsel. For the document request, it offers to create a matter, and the usual answer is yes because subpoenas are almost always material enough to track. If no legal hold has been issued with the subpoena's scope, the skill hands off immediately to:

```
/legal-hold --issue
```